# Synthetic Test Data for Prompt Templates

A prompt template is a prompt with blanks in it. The Claude Cookbook notebook "Generate synthetic test data for your prompt template", published August 16, 2024, calls these blanks "variables" and writes them in double curly braces. Its illustration looks like this:

```
Here's some things I want you to analyze:

{{thing1}}

{{thing2}}

These things are [description of things]. Please read them carefully and [do some task].
```

Here `thing1` and `thing2` are the variables. A good template holds up across many different values of them, so testing it requires a supply of values to substitute in.

Real-life values serve when a developer has them. Some developers have none, and others hold real values that privacy reasons keep them from using in tests. For both cases the notebook proposes the same remedy: ask Claude to invent the values. It demonstrates the method in Python with Claude and the Claude API, producing synthetic test cases that help a developer evaluate a template and then improve it.

Generated cases pay off in two ways. The first is prompt evaluation, in which the developer runs the filled-in template and watches how Claude performs on realistic examples. The second is prompt improvement through multishot examples, meaning input/output pairs given to Claude as demonstrations.

Four kinds of functions carry the workflow. They extract the variables from a template, construct example blocks, generate test cases, and refine the results iteratively.